A running-coach app slips the runner's current pace and distance into the conversation before each question. Ten kilometers in, the history is full of outdated readings that cost tokens. The developer's cleanup code deletes them, but that edits the history and spoils the cache.

Turn-scoped system messages were released for this pattern, in beta, on September 1, 2026. Send the `mid-conversation-system-clear-at-2026-08-21` beta header and mark the mid-conversation system message with `clear_at`:

```json
{
  "role": "system",
  "content": "Current pace is 5:40 per km at 10 km.",
  "clear_at": "next_user_message"
}
```

The message renders for the current turn only, then remains in the history at no token cost. Per-turn reminders don't pile up, and they don't invalidate the prompt cache or later thinking blocks. The app leaves old readings in place and the cleanup code can go.